**Q: Our wiki sits behind a private MCP server. We're on Claude Models on Google Cloud (Anthropic managed). Would changing environment type get us an MCP tunnel?**

Changing the environment won't help, because the limit is tied to the platform. In Claude Managed Agents (beta), Anthropic connects to the agent's MCP servers, and an MCP tunnel is a way to reach a private one. Tunnels are offered only on the Claude API. There they work with either a cloud environment or a self-hosted sandbox, and they are in research preview, so you need to request access. On Claude Models on Google Cloud (Anthropic managed) and on Claude Platform on AWS, MCP tunnels are unavailable under both environment options.